To match preference text to a person, read the `user` object, which gives the member's `id` and current `email_address` beside `conversation_preferences` and `cowork_global_instructions` in each item of the `data` array. To learn whether another page remains, check the boolean `has_more`, and take the token for that request from `next_page`, which becomes `null` on the final page. This is the response shape of the Claude Compliance API's beta endpoint `GET /v1/compliance/organizations/{org_uuid}/user_preferences`.